**My draft has a name, an agent and a cron line. What am I missing?**

*First Claude Managed Agents scheduled deployment, Python SDK.*

Two things. `environment_id` is required alongside `agent`, and both take the same shapes that `sessions.create` accepts. You also need `initial_events`, the list that kicks off each run, with at least one `user.message` or `user.define_outcome` in it. Setting `async_tools` is recommended on new deployments too. The feature is in beta, and the SDK adds the `managed-agents-2026-04-01` header.

```python
deployment = client.beta.deployments.create(
    name="Nightly triage",
    agent=agent.id,
    environment_id=environment.id,
    async_tools={"type": "enabled"},
    initial_events=[
        {
            "type": "user.message",
            "content": [{"type": "text", "text": "Run the nightly triage."}],
        },
    ],
    schedule={
        "type": "cron",
        "expression": "0 22 * * *",
        "timezone": "America/New_York",
    },
)
```